**From what I can tell, the Zoom plugin's Android Video SDK skill isn't flagged as something a user invokes directly. Correct? And what phrases is it tied to?**

Correct. The `zoom-video-sdk-android` skill, in the partner-built Zoom plugin of Anthropic's `knowledge-work-plugins` repository, is marked as not user-invocable in its frontmatter, the metadata block at the top of its `SKILL.md` file. The same block lists four trigger phrases:

```yaml
user-invocable: false
triggers:
  - "video sdk android"
  - "zoom video android"
  - "android custom video"
  - "android video session"
```

All four phrases contain the words "android" and "video". The plugin's README separately lists explicit slash workflows, such as `/start` and `/debug-zoom`, which are also implemented as skills.